A user who needs a matter's project number can ask Claude for it in plain language when a certain marketplace plugin is added, and the same plugin identifies active projects along with other key details. It also tells the user which workspaces and applications are available, and it helps with discovering reports and opening dashboards. These three lookup uses appear in the Claude marketplace listing for the Epiq Access plugin, which connects to the Epiq Access platform.